**Reference material behind Claude Fable 5**

Claude Fable 5 (`claude-fable-5` on the Claude API) is a legacy model, released on June 9, 2026. Two published documents describe how Anthropic deploys it, and they answer different questions.

The first is the system prompt. When people use Claude Fable 5 on claude.ai or in the Claude apps, the model runs with a system prompt, and the text of that prompt is published. It appears in the system prompts release notes of the Claude Platform documentation. Anyone who wants to read what Claude Fable 5 is told in those products should look there.

The second is the system card, which reports safety evaluations and deployment decisions. Claude Fable 5 does not have a card to itself. One card covers both Claude Fable 5 and Claude Mythos 5. Claude Mythos 5 has the same specifications and pricing as Claude Fable 5, but it is offered separately for defensive cybersecurity workflows, and only organizations verified through Anthropic's verification programs, such as the Cyber Verification Program, can use it.

How long a model stays available is a separate question, and it belongs to the "Model deprecations" page of the Claude Platform documentation. That page records lifecycle status and retirement commitments for every Claude model. For Claude Fable 5, the status is Active (legacy), and retirement comes no sooner than June 9, 2027. Claude Fable 5.2 is the current Fable model, and developers on Claude Fable 5 should consider migrating to it.